**Midway through an ID correction, our Owner says the install's CA shows as revoked under Certificates on the correct Claude Enterprise MCP tunnel. Which fingerprint do I use for cleanup, old or new?**

The old one. For an install whose server certificate is issued by setup, a certificate authority (CA) fingerprint that appears revoked under **Certificates** on the correct tunnel means you replace the CA that setup created right away. Record the old fingerprint as you do so. That recorded value is what you use in two later cleanup steps: comparing fingerprints with the wrong tunnel's installs, and having an Owner revoke credentials on the wrong tunnel. Those two steps apply only when another tunnel is involved.